**My plugin's hook runs in projects where nobody has set the plugin up. What should the script do first?**

It should check whether the settings file exists and leave immediately if it doesn't. The plugin-dev toolkit's plugin-settings reference calls this the quick exit pattern, for Claude Code plugin hooks that read a `.claude/plugin-name.local.md` file:

```bash
if [[ ! -f "$STATE_FILE" ]]; then
  exit 0  # Not active
fi
```

Here `$STATE_FILE` holds the path to the settings file. The reference gives two reasons for putting this test first: it avoids errors when the plugin isn't configured, and it keeps the hook fast. Both multi-agent-swarm and ralph-loop check for their file's existence before any parsing.